Asking for several completions in one OpenAI SDK request fails against Claude, because Anthropic's compatibility layer answers with a 400 error whenever `n` is anything but 1. Output limits carry over intact through `max_tokens` or `max_completion_tokens`, streaming through `stream` and `stream_options`, and parallel tool calling through `parallel_tool_calls`. Stop sequences given in `stop` function as long as they are non-whitespace, and a Claude model name belongs in `model`.